**On-demand loading: tools, skills and `defer_loading`**

On-demand loading on the Claude API takes two forms. Placing a large reference document behind a tool or skill keeps it out of every prompt. Tool search with `defer_loading` does the equivalent for many or heavy tool schemas. Each has a limit. The document move fails when calls need most of the document rather than one section, or when the eval shows misses on cases that hinge on rules the model has to go looking for. Tool search is overhead when schemas total under roughly 10K tokens.